`anthropic_beta_claude_tag_slack_workspace` manages a Slack workspace's Claude Tag settings in Terraform. Destroying this resource only ends Terraform's management, and the workspace keeps its settings. `anthropic_beta_claude_tag_bundle_target` represents a Bundle target, which attaches a Bundle to a channel or workspace. Destroying that resource detaches the Bundle. Both resources use the Claude Tag API, a beta limited to Claude Enterprise organizations.